**Supersql With and Without the Mac App: A Comparison**

The marketplace listing for the Supersql plugin for Claude separates work that is available directly in Claude from work that depends on the Supersql app being on a person's Mac.

**In Claude, free and with no account**

The listing says that people can check, fix, convert and explain SQL for Postgres, MySQL and SQLite. They can also put questions to a CSV, Excel, Parquet or SQLite file. The listing states that these tasks cost nothing and need no account.

File questions have a related skill, `supersql-data-files`, which handles CSV, Excel, Parquet and JSON files in SQL. It covers adding a file, seeing its columns, answering a question from it, joining two files, and getting the result back as another kind of file.

**With the Supersql app on a Mac**

A person's own databases are a different case. They need the app, and the listing gives the reason in these words: "Claude cannot reach them without it." The listing also states that Supersql never asks for a password.

The `supersql-agents` skill describes how agents work on a person's own Postgres and SQLite databases by this route. Claude Code, Claude Desktop and Cursor connect through the app's local MCP (Model Context Protocol) server, and their access is read only.

**The dividing line**

Explaining a MySQL query or questioning an Excel file falls in the first group. Having Claude Code read from one's own Postgres database falls in the second group and requires the Supersql app on a Mac.